**Checking the Windows message queue without blocking**

A Zoom Windows SDK application sometimes has to process the Windows messages that deliver SDK callbacks without stalling on an empty queue. A call that comes back at once when nothing is waiting gives high flexibility, at the cost that repeating it in a tight loop can spin the CPU. The fix is a sleep on each pass. In the Zoom plugin's Windows message loop guide (anthropics/knowledge-work-plugins), the function with these traits is `PeekMessage`.

```cpp
while (!g_authenticated) {
    MSG msg;
    while (PeekMessage(&msg, NULL, 0, 0, PM_REMOVE)) {
        TranslateMessage(&msg);
        DispatchMessage(&msg);
    }
    std::this_thread::sleep_for(std::chrono::milliseconds(100));
}
```